# Questions and answers: reply mode, guests and change detection in Claude Tag channels

These answers concern values returned by `anthropic_beta_claude_tag_slack_channels`, the data source in the Anthropic Terraform provider that lists the Claude Tag channels of a Slack workspace.

**What does `reply_mode` describe?**
It describes how Claude takes part in the channel. Four options exist: `always_awake`, `automatic`, `mention_only` and `thread`.

**Why is `reply_mode` null for a channel?**
The channel has not stored one yet. Claude then follows the reply mode chosen in Slack, if one was chosen, and uses `automatic` if not.

**Can a workspace supply the reply mode for its channels?**
No. Only a channel stores a reply mode and no settings level passes one on, which is why the value is always null on a workspace.

**Can a stored reply mode be returned to null?**
It cannot. Changing it is possible, but clearing it is not.

**Which setting matters when a Slack guest is present?**
That is `guest_policy`, which says what Claude does in a channel while a Slack guest is in it. Its options in the schema are `allow`, `channel_only` and `restrict`, and unlike `reply_mode` it is decided by the nearest settings level that sets it.

**Does a newer `updated_at` prove that a setting changed?**
No. The attribute records when Claude Tag's record of the channel last changed. Every setting change moves it, but it can also move when something that no response holds changes. Treat a later value as a reason to read the channel again.

**Will `updated_at` reveal a Bundle change?**
Attaching or detaching a Bundle does not by itself move it.